**Memory tool errors and the text editor tool**

The memory tool on the Claude API handles errors in patterns similar to those of the text editor tool, another Anthropic-provided tool. Each memory command also has error messages documented specifically for it. `create` reports `"Error: File {path} already exists"` in the reference behavior, although overwriting is a valid alternative. `rename` reports `"Error: The destination {new_path} already exists"` and does not overwrite. `delete` reports `"Error: The path {path} does not exist"`. Your application, which runs the commands, returns these strings to Claude.